PR Steward in Claude Code doesn't start by itself on a bot's github.com pull request that was already open when you listed the bot in the `steward:` block of `.claude/skills/steward/SKILL.md`, or when the repository was set to **On**, if it hasn't been pushed to, reopened, or marked ready for review since. To get it started, comment `@claude steward`, or have the bot push again so that the checks run again.